**Q: How can I tell whether Claude Code actually asked my LLM gateway for its models?**

Check the debug log. With `CLAUDE_CODE_ENABLE_GATEWAY_MODEL_DISCOVERY=1` set, start a session in debug mode:

```bash
claude --debug
```

Then open `~/.claude/debug/<session-id>.txt` and search for lines tagged `[gatewayDiscovery]`. On the first successful discovery, Claude Code records the number of models it cached. After that it writes the entry again only if the gateway's model list has changed, so the absence of a new count on a later run can simply mean the list is the same. Failures are logged in the same place: a `404`, a timeout, or a redirect will be visible there.